Class and protocol maps, file references and member lists make up the stated contents of an API reference snapshot for Zoom's iOS Meeting SDK. Alongside it comes documentation coverage of FAQ and error-code pages, PKCE/start/join/auth, the feature tracks for both default UI and custom UI, and setup/get-started pages. Both lists are recorded under the heading "Validation Snapshot" in the Meeting SDK iOS Guide, part of the partner-built Zoom plugin for Claude in the GitHub repository anthropics/knowledge-work-plugins.